Nested tables, fields and other exotic RTF constructs fall back to plain text when a clinical document is read, while ordinary EHR (electronic health record) note bodies decode well enough, according to the project's README. The reason is the decoder: a group-aware strip covering cp1252, `\uN` and `\bin`, kept minimal instead of being a complete RTF parser. This is a listed limitation of mcp-server-fhir, the experimental FHIR server in the anthropics/healthcare repository.